**Where and when to ask each reserve follow-up**

To see ultimate losses at tail factors of 1.010, 1.015, 1.020 and 1.025 with everything else held constant, a user waits until the workbook is clean and asks Claude for Excel. A methodology change section for the filing waits until the reserves are locked and goes to Claude for Word. A comparison of link ratios with NAIC industry benchmarks goes back to the Claude conversation where the review was first run. These are the follow-ups in Claude Academy's reserve review workflow.